After generating its research summary, the clinical-trial-protocol-skill in Anthropic's anthropics/life-sciences repository shows a completion message with four key findings: the number of similar trials found, the recommended pathway, the number of FDA guidance documents identified and the recommended study design. It then offers to continue with full protocol generation or to exit and review the summary. Continuing sets:

```
execution_mode = "full_protocol"
```

The full workflow then starts from Step 2, because Steps 0 and 1 are already complete.